**My copy of the strong parallel-calls prompt got truncated. How should it start and finish?**

Someone pasted it into our config by hand and I suspect the ends are off. We use the Claude API.

**Answer:** The stronger system prompt for Claude 4 and later models is wrapped in `<use_parallel_tool_calls>` tags and is recommended when the default level of parallel tool use isn't sufficient. Its first two sentences are:

```text
For maximum efficiency, whenever you perform multiple independent operations, invoke all relevant tools simultaneously rather than sequentially. Prioritize calling tools in parallel whenever possible.
```

Its last sentence, just before the closing tag, is:

```text
Err on the side of maximizing parallel tool calls rather than running too many tools sequentially.
```

Between them come examples about reading files and running read-only commands in parallel.